Excluding vendor management from a comparison of a regulation with company policies makes the result read "no policy addresses vendor management", an outcome worse than showing the gap. Claude is told to explain consequences like this whenever a user narrows the scope. It must also repeat the banner disclosing the exclusion word for word on every gap tracker entry that comes from the comparison, and caution the `gap-surfacer` skill against presenting it as a complete compliance picture. The example and the instructions belong to policy-diff, a regulatory-legal plugin skill in Anthropic's claude-for-legal repository.